Passing `--profile` to the `ant` CLI selects a named configuration file outside the Anthropic SDK's usual credential order. In that order, `ANTHROPIC_PROFILE` ranks third, beneath `ANTHROPIC_API_KEY` and `ANTHROPIC_AUTH_TOKEN`. The flag behaves differently: with the latest version of `ant`, API requests that use a profile given through `--profile` ignore `ANTHROPIC_API_KEY`, `ANTHROPIC_AUTH_TOKEN` and `ANTHROPIC_BASE_URL`. The flag and the environment variable are therefore not interchangeable.